**The effort `system` message: two positions, two outcomes**

The `system` message used for per-message effort (Claude API, beta on select models) picks its starting turn by where it sits in `messages`.

| Position | First turn at the new level |
| --- | --- |
| Directly after a `user` turn with new input | Claude's reply to that same turn |
| Any other place, for example after an `assistant` turn | The next `user` turn with new input |

A `user` turn containing only `tool_result` blocks isn't new input, so a message placed after one falls in the second row.